A graduate student writing about labor protections wants to know who speaks for people employed inside private homes, and how many such workers there are. She has found plenty on factory and office unions but little on this group.

One organization to look at is the National Domestic Workers Alliance (NDWA), which represents nannies, house cleaners, and home care workers. Anthropic's customer Q&A with NDWA, "Building dignity-driven AI," puts this workforce at an estimated 2.2 million people. It describes them as often working in isolation, with no HR department and few of the protections that other workers take for granted. For her paper, the student should present the 2.2 million figure as an estimate and name the three occupations that NDWA covers: nannying, house cleaning, and home care.